**One request, several model names. Which of them have to handle async tools?**

Besides the main `model`, our Claude Messages API calls list backups in `fallbacks` and use the advisor tool. We also retry on another model in our own code.

**Answer:** All of those extra models do, once the request contains the wait tool, a running result (a `tool_result` with `status: "running"`) or a late result (a further result for the same call, sent afterward). Each entry that you list in `fallbacks` must support async tools, or you get a 400 error. The same goes for the advisor's `model`. The model that your own retry code switches to must support them too. Declaring the wait tool is enough to bring these rules into force, even before any call has gone async.